**Could accepting the ZDR terms switch ZDR on more widely than we intend?**

*I'd planned to accept today and sort out our workspaces next week.*

Yes, it could, so review the separation first. If you have Legacy ZDR, accepting the end-customer zero data retention (ZDR) terms in Anthropic's Verification Portal turns on access with ZDR to the Claude models that your terms cover. That access reaches every workspace without 30-day retention in the organizations that serve your end customers (your own customers). Since only eligible end customers may get ZDR on those models, read up on how to separate eligible traffic before accepting.

Claude Models on Google Cloud (Google managed) has a similar effect: accepting can also give ZDR to a whole linked Google Cloud project.